# Decision guide: where a Claude Code permission setting belongs

Claude Code accepts permission settings at several scopes. Choose by asking how far the setting should reach.

**It should follow you into every project.** Use user settings, which live in `~/.claude/settings.json`, or in `$CLAUDE_CONFIG_DIR/settings.json` when `CLAUDE_CONFIG_DIR` is set. The similarly named `~/.claude/settings.local.json` is the wrong choice: it has local scope, and Claude Code reads it only in sessions started in the home directory itself.

**It belongs to one project.** Use the project's `.claude/settings.json`. Expect a gate on anything that grants capability. Claude Code ignores `permissions.allow` rules and `permissions.additionalDirectories` entries there until the person running it accepts the workspace trust dialog for that folder. Rules of the `deny` and `ask` kinds don't wait, because all they do is restrict.

**It is policy for a whole organization.** An administrator deploys it as managed settings, the scope meant for centralized control, which outranks user and project settings. Two limits apply. Developers can still change or add to some values, and server-managed settings are a client-side control that a session doesn't apply in certain cases.

**You want bypass mode switched off.** Bypass mode is one of Claude Code's permission modes, and `disableBypassPermissionsMode` is the setting that blocks it. Organizations typically place the setting in managed settings to enforce policy, but it works from any scope. An individual with no administrator involved can add it to their own settings and lock themselves out of that mode.